Cache diagnostics on the Claude Messages API returns `"diagnostics": null` when it compares a request with the one identified by `previous_message_id` and finds no divergence before the last cache breakpoint. If `usage.cache_read_input_tokens` on that response is high, the interpretation is simple: the prompt cache hit. The reading depends on the request having passed a real previous response `id`. A first turn, sent with `previous_message_id: null`, always returns `null` and so is not covered by it.